An engineering manager looks at a scanner report full of small issues, each rated minor, and is tempted to close them all. A colleague asks whether an attacker could combine three or four of them into something worse.

That combination is called an exploit chain: an attack in which the attacker links several individually minor weaknesses into a path to something serious. No single weakness looks alarming, and the danger lies in how they connect.

According to Anthropic's article of October 6, 2026, this was a theme across the organizations in Project Glasswing, its limited access program for defenders of critical infrastructure. Existing cybersecurity tools can identify single vulnerabilities in a silo, but exploit chains are much harder to trace. For the manager, a list of separately rated findings therefore leaves the colleague's question open, because answering it means tracing how the weaknesses link up.